# AI Fluency for Builders: An Overview

AI Fluency for Builders is a course on Claude Academy for the people who make things: product people, engineers and makers, whom the course groups together as "builders." Its aim is practical skill in collaborating with AI. Builders who take it are meant to gain impact and efficiency while still owning the full arc of their work, from the original problem to the shipped solution.

The course is organized around the 4D Framework, a set of four interconnected competencies:

- **Delegation**
- **Description**
- **Discernment**
- **Diligence**

These four are taught through real builder tasks. The range runs from framing a customer problem at the start of a project to shipping a product at the end, and the course considers what responsible AI integration means along that whole path. It adapts the framework to a context where the speed of implementation and the human role in judgment raise particular considerations.

Two organizations made the course in partnership. Anthropic is a frontier AI safety company and the maker of Claude. CodePath is a nonprofit that is reprogramming computer science education to create the first AI-native generation of builders. The material draws on research with engineers and product builders about what they need from AI adoption, what concerns them about it and what they hope it will do.

In size, AI Fluency for Builders is 9 lessons and 1 quiz, with a length of about 3 hours. A completion badge is available, and learners earn it by completing the final course quiz.